**Q: I have a folder of customer feedback and no idea how to analyze it. Can I hand it to Claude Fable 5 without choosing a method?**

You can, and Anthropic calls this "delegating the approach" in Claude Cowork. You give Claude the material and describe the outcome you want. Anthropic's example prompt is: "Here is last quarter's customer feedback. Find out why cancellations rose and what we should change."

Several reasonable ways through such a folder may exist, and the right one depends on what the feedback contains. Anthropic says Claude Fable 5 makes that choice well: it reads everything, picks an approach, and checks its conclusion against the feedback before bringing it to you. You then judge the answer without having specified how Claude gets there.